A developer who explains the same reporting conventions to Claude on Monday, again on Wednesday and once more on Friday is using prompts for something they were not meant to carry. Prompts are conversation-level instructions suited to tasks done once. Guidance that recurs can be written a single time and brought in on demand, with no repetition from one conversation to the next. On Claude Platform, that reusable form is an Agent Skill.